An operations analyst, Kwame, is building an inventory sheet of where his company's Anthropic trace data is exported. Before choosing columns, he wants to know what he can pull out for each export target.

The `anthropic_telemetry_destination` data source in Anthropic's Terraform provider returns ten read-only attributes for an OpenTelemetry destination: `created_at`, `delivery_health`, `display_name`, `endpoint_url`, `header_names`, `id`, `state`, `traces`, `updated_at` and `workspaces`.

Some of them need care in his sheet. `display_name`, the human-readable name, is null when none was set, so that column can be empty. `traces` holds the destination's settings for the traces it receives, and `workspaces` says which of the organization's workspaces the destination covers. Both are nested attributes rather than single strings.

```hcl
output "destination_name" {
  value = data.anthropic_telemetry_destination.main.display_name
}
```